**Which setting controls the Anthropic access token's lifetime**

An Azure workload using Workload Identity Federation handles two tokens: the one Microsoft Entra issues and the `sk-ant-oat01-...` Anthropic access token it gets back from `POST /v1/oauth/token` for calling the Claude API. The second one is refreshed by the Anthropic SDK, so application code needs no refresh loop of its own. How long each such access token lives, 600 seconds for example, is set on the federation rule and is separate from the Entra token's lifetime. The rule field is `token_lifetime_seconds`.